To learn whether Claude ran any code for a question, the developer of a museum attendance explorer scans each reply for phrases like "I calculated". The heuristic misfires constantly.

A Claude API response already reports this. With the code execution tool, which runs Bash commands and file operations in Anthropic's sandboxed container, the `usage` object carries a nested `server_tool_use` object next to the token counts:

```json
{
  "usage": {
    "input_tokens": 105,
    "output_tokens": 239,
    "server_tool_use": {
      "code_execution_requests": 1
    }
  }
}
```

The app can log `code_execution_requests` from each response and drop the text matching. The token fields don't describe execution time, because that time is tracked separately from token usage. Execution time is what gets billed when the request has no `web_search_20260209` or `web_fetch_20260209` (or later) tool, so a cost report built only on `input_tokens` and `output_tokens` would leave it out.